The order of work on a newly installed self-hosted Claude Managed Agents server is server settings first, agents second. A fresh installation leaves five features switched off until you set them up, so list which of them your application relies on and set those up before creating any of its agents. The five are the Files API, web tools, MCP servers, environment variable credentials, and Git repositories.